# Two config files compared: plugin settings and the shared company profile

The `/ai-governance-legal:customize` skill, part of the AI Governance plugin in Anthropic's anthropics/claude-for-legal repository, tells Claude to begin by reading two files. They differ in reach.

**The plugin config**

```
~/.claude/plugins/config/claude-for-legal/ai-governance-legal/CLAUDE.md
```

This file belongs to the `ai-governance-legal` plugin and is the one that the skill checks before going further. If it does not exist, or still contains `[PLACEHOLDER]` values, the user is told to run `/ai-governance-legal:cold-start-interview` first, because customize is for adjusting a profile already in place.

**The shared company profile**

```
~/.claude/plugins/config/claude-for-legal/company-profile.md
```

Located one level up, this file receives changes to company name, industry, jurisdictions, practice setting and stage. After writing to it, Claude is instructed to note that the change affects all 12 claude-for-legal plugins, so any plugin that reads the jurisdiction footprint sees the new value.

**Settings outside the shared list**

Several groups in the practice profile concern AI governance specifically. The AI system inventory gives each system's role (provider, deployer, etc.) and its EU AI Act tier, and it has its own editor in `/ai-governance-legal:ai-inventory`. Vendor AI governance stores playbook positions that include model-change notice, liability and training-on-data. Impact assessment house style determines stakeholder framing, risk scoring format and section order for AI impact assessments (AIAs). None of these is among the five items that the skill names as shared-profile changes.